**Questions and answers about `cma-egress`**

*What is it?*
`cma-egress` is the egress gateway of self-hosted Claude Managed Agents. It ships in the release archive as a proxy and sits between the sandboxes, where agents run their commands, and the internet. It stays off until an operator turns it on.

*Why would I turn it on?*
The usual reason is an environment variable credential. With that kind of credential, an agent's commands can call a service even though the sandbox never holds the secret, only a placeholder. The gateway puts the real value into requests bound for the hosts that the credential lists. A server whose gateway is off does not accept these credentials.

*What do sandboxes give up?*
Direct internet access. The gateway becomes their only route out, and it connects only to hosts named in the server's `egress.allowed_hostnames` setting.

*Can one pattern cover all of a vendor's subdomains?*
No. Wildcards are not allowed. Each entry is an exact public hostname, such as `api.github.com`.

*Is it enough to list the host that the credential is for?*
Only if the agents contact nothing else. The list has to include every host that the agents' commands download from, because the gateway will not connect to a host that is missing from it.

*Does a custom sandbox image need a change?*
Yes. An image that you built yourself must start the worker through `cma-with-egress`.